**Anatomy of a sandbox configuration directory**

A configuration profile is a named set of files from which a client reads its authentication. The Anthropic SDK, Claude Code and the Claude Agent SDK can all use one to find the OAuth access token of a Linked billing customer. Linked billing belongs to Claude Platform OAuth, which is a Beta Service.

The directory holds two folders side by side:

```
<configuration directory>/
  configs/customer.json
  credentials/customer.json
```

The file under `configs` declares the authentication type:

```json
{
  "version": "1.0",
  "authentication": {
    "type": "user_oauth"
  }
}
```

It has no `client_id`, and that omission is deliberate. When a profile includes one, the SDK expects the file to contain a refresh token and performs refreshes on its own, which is work that belongs outside the sandbox.

The file under `credentials` carries the token:

```json
{
  "type": "oauth_token",
  "access_token": "sk-ant-oat01-...",
  "expires_at": 1793635200
}
```

Here `expires_at` is the moment the token expires, counted in Unix seconds. The file has to exist before the agent starts and has to be rewritten right after every refresh. A running SDK client picks up the new token with no restart.

Two environment variables connect the client to these files. `ANTHROPIC_CONFIG_DIR` holds the path of the directory, and `ANTHROPIC_PROFILE` holds the profile name, `customer`.

Other credentials in the sandbox can take precedence over the profile, so all of them must be unset. The list includes the `ANTHROPIC_API_KEY` and `ANTHROPIC_AUTH_TOKEN` environment variables and, for Claude Code, the `CLAUDE_CODE_OAUTH_TOKEN` environment variable and the `apiKeyHelper` setting.